Too little detail and too much detail both spoil a case in a Claude eval. Omit the format, filename or output that the case requires and it is under-specified. Dictate every step and it is over-specified, with no decision left to the model. A further test is to picture two domain experts judging one response separately: they should agree on whether it passes, which a request for a "good" summary does not ensure. These questions form the check for unambiguous success criteria.